**A listed fallback model got no attempt**

A developer reading `usage.iterations` on a Claude API response may find no entry for a fallback model that was expected to run after a refusal. That array records the attempts, with a `fallback_message` entry as the signal that a fallback model ran. One possible explanation is the kind of request: with the server-side fallback beta (`server-side-fallback-2026-07-01`), the API might skip a fallback model when the request is on a message thread.